The architecture of Brand Voice, Tribe AI's plugin for Claude Cowork, has three kinds of components. Skills provide domain knowledge and orchestrate workflows, and they activate automatically based on user intent. Agents handle heavy autonomous work: searching platforms, analyzing documents, parsing transcripts, generating content and validating quality. Commands are explicit user entry points that trigger the skill workflows, for example `/brand-voice:enforce-voice`.